**Q: We'd like to stay on Opus. How much does turning down effort save in practice?**

One measured case comes from the Claude Cookbook cost optimization guide (August 9, 2026), which ran an Opus claims adjudication agent on the Claude API over ten insurance claims, twice per setting. The `effort` parameter scales the thinking and tool-use tokens that the model spends, without swapping the model.

| Opus effort | Cost per task, trial 1 | Cost per task, trial 2 | Pass rate |
|---|---|---|---|
| high | $0.1498 | $0.1512 | 10/10 in both |
| medium | $0.1367 | $0.1370 | 10/10 in both |
| low | $0.1206 | $0.1205 | 10/10 in both |

Cost went from about $0.15 to about $0.137 to about $0.12 per task with no lost claims. The figures belong to that eval, with prompt caching on, so measure your own workload.